**The 24.85-day timer ceiling**

A 32-bit timer in the runtime tops out at roughly 24.85 days, and most duration flags on the Claude Code self-hosted runner (public beta, Team and Enterprise plans) have a maximum chosen to stay under that ceiling. Seven days is the limit in two places: 10080 minutes for the `--*-min` flags and 604800 seconds for `--drain-grace-sec`. A 24-hour limit, 86400 seconds, applies to `--drain-wait-sec`. Two flags have no cap at all, `--post-session-hook-timeout-sec` and `--session-stop-grace-sec`.